A gateway, framework, or SDK sitting between your application and Claude may need to recognize the model you call, so include it in your upgrade. The order for Messages API code is to check that your platform carries the model, then update the ID and those components together. Cloud platform users and anyone with ZDR (zero data retention) have a further condition, the data retention requirement. The model in question is Claude Opus 5.6, ID `claude-opus-5-6`, and swapping only the ID can still return a 400 error on requests that work today.